An engineer at a travel agency has a tool that books hotel rooms. Sometimes the booking fails because the hotel is full. She is unsure whether that failure should surface as an error of the protocol itself or travel back as part of the tool's ordinary reply.

For MCP servers, the best practices reference in the mcp-builder skill (anthropics/skills repository) gives two rules. Use standard JSON-RPC error codes, and report tool errors within result objects rather than as protocol-level errors. A failed booking is a tool error, so it belongs in the result. The reference's TypeScript example marks such a result with `isError: true`:

```typescript
return {
  isError: true,
  content: [{
    type: "text",
    text: `Error: ${error.message}. Try using filter='active_only' to reduce results.`
  }]
};
```

She keeps this shape and rewrites the text to suit hotel bookings. Where her server does use error codes, they are the standard JSON-RPC ones.